Marta, a hospital pharmacy supervisor, came back from a week of leave and found her team's Slack channel full of conversation she hadn't read. She wanted a digest of what had happened lately without scrolling through all of it.

The partner-built Slack plugin in Anthropic's GitHub repository anthropics/knowledge-work-plugins has a command for this job, `summarize-channel`, defined in `partner-built/slack/commands/summarize-channel.md`. Its front matter states its purpose:

```
---
description: Summarize recent activity in a Slack channel
---
```

The command expects a channel name, which arrives as `$ARGUMENTS`, the placeholder for the text supplied to the command. It strips any leading `#`, so Marta can give the name as `#pharmacy-team` or `pharmacy-team`, and both refer to the same channel. From that name, the command directs Claude to locate the channel, read its recent messages and write a summary.